**When the promptable classification matters**

The promptable or non-promptable classification on Claude Platform separates offerings with open-ended instructions and output from offerings that limit either one. It becomes relevant when you offer your own customers (end customers) Enterprise Frontier Safeguards (EFS) or, on certain models, zero data retention (ZDR). Three situations make it most important: you want to serve end customers who aren't eligible, your product uses Claude in more than one way (a recap and a chat, for example), or you plan to change what end customers can enter or see.